SEP-2085, created on 2025-12-05, sets the procedure for amending Model Context Protocol governance, including a comment period during which affected parties can review a proposal before the vote. It considered longer periods, for example 30 days, and deemed them excessive for a project that already has regular bi-weekly Core Maintainer meetings. The minimum it specifies instead is five days. Because SEP-2085 has reached Final status, it is preserved as a record of the accepted design and does not track subsequent changes.